The route limit of an MCP tunnel in Claude Enterprise is 100 routes per tunnel. Every route counts, including any route for an OAuth authorization server. Going above 100 affects more than the extra routes: the tunnel client of the tunnel stack can't connect at all, and none of its routes work.